The Campaign Monitor plugin for Claude can audit a draft campaign against email best practices before it is sent. The audit flags issues such as subject line length, missing preview text, and problems with links and images. It makes no changes while doing so. A user can start one with a request like "Audit my latest draft against email best practices."